Version 4.6 is the starting point to remember. From Claude 4.6 onward, and also on Claude Mythos Preview, the Claude API can summarize the earlier parts of a long conversation on the server so that it continues beyond the context window limit. This capability is offered as a beta on those models, and its name is server-side compaction.